**IP allowlisting doesn't limit externally shared artifacts**

IP allowlisting, the Enterprise-only Claude feature that restricts access to approved IP addresses, doesn't limit artifacts shared outside the organization. To keep artifacts behind the allowlist, turn off two settings in Organization settings > Artifacts: **External sharing** and **Email invitations outside your organization**. Artifacts that were individually allowed for external sharing stay available outside the allowlist.